# How to turn off the Claude Code Remote tools in a self-hosted environment

Claude Code cloud sessions come with an MCP server named Claude Code Remote, which Anthropic's control plane attaches. Its tools let Claude create cloud scheduled tasks, start and steer other cloud sessions, attach more repositories, and follow pull request activity. The steps below remove all of those tools from sessions in a self-hosted environment, where a runner process on your infrastructure executes the sessions. Self-hosted environments are in public beta on Team and Enterprise plans.

1. **Write one deny rule per server name.** Depending on how a session was created, the control plane registers the server under one of three names. Claude Code compares rule names exactly, case included, so all three rules are needed:

   ```json
   {
     "permissions": {
       "deny": [
         "mcp__Claude_Code_Remote",
         "mcp__claude-code-remote",
         "mcp__bf7c680d-5fdc-5ef4-b4a0-abadb619bf0a"
       ]
     }
   }
   ```

   These rules name the whole server, so tools that it gains in the future are covered too.

2. **Choose where the rules live.** Server-managed settings reach sessions without any change to the runner. The alternative is `~/.claude/settings.json` on the runner. That file is the one to use when the runner sends model requests to Amazon Bedrock or Google Cloud's Agent Platform, or when it serves Claude Tag channel sessions, since server-managed settings don't reach those sessions.

3. **Verify the result.** Start a session on the environment and ask Claude to list its MCP tools. A denied tool is removed from Claude's context by Claude Code, so a working rule shows up as the tool's absence from the answer.